**Practicing MCP Registry publishing without your own server**

Someone who wants to walk through publishing to the MCP Registry, which is in preview, but has not written a TypeScript Model Context Protocol (MCP) server can borrow a ready-made one. A shallow clone of the `modelcontextprotocol/quickstart-resources` repository supplies it, and the clone is removed once the directory is copied:

```bash
git clone --depth 1 https://github.com/modelcontextprotocol/quickstart-resources.git
cp -r quickstart-resources/weather-server-typescript .
rm -rf quickstart-resources
cd weather-server-typescript
```

The sample server obtained this way is `weather-server-typescript`.